A new session starts with an empty context window, and neither compaction nor tool-result clearing helps there, since both act only on the current context. For an agent to pick up what it learned earlier, the knowledge has to live in files that outlast the conversation. The Claude API's memory tool provides this: a directory of persistent memory files that Claude can create, read, update and delete, with the developer's application carrying out the operations and storing the data.